**Q: My guess is that Parcha would have shipped its research product anyway and the Claude Agent SDK just sped things up. Fair?**

Parcha's CTO says otherwise. Speaking in Anthropic's customer case study about the company's open-source intelligence research product for compliance analysts, Miguel Rios Berrios says: "The Agent SDK unlocked this capability—we literally would not have built this product without it." He also compares its reach to that of coding agents. In his account, the Claude Agent SDK lets Parcha reach every compliance person with a solution out of the box, "in the same way that coding agents put power into every engineer's hands."